An amateur astronomy planner suggests what to observe each night. Its developer, working against the beta Messages endpoint of the Claude API in C#, notices that `ContentBlock` resolves without any prefix and declares the loop variable over the reply with that type. The types do not match.

In the Anthropic C# SDK at version 13.1.0, several names in `Anthropic.Models.Beta.Messages` have no `Beta` prefix: `Speed`, `Display`, `Effort`, and helper unions such as `Tool` and `ContentBlock`. The plain `ContentBlock` exists there, but it is not what a response contains. A beta response's blocks are `BetaContentBlock`:

```csharp
using Anthropic.Models.Beta.Messages;

BetaMessage resp = await client.Beta.Messages.Create(betaParams);

foreach (BetaContentBlock block in resp.Content)
{
    // narrow each block with a TryPick* call
}
```

So `Speed`, `Display` and `Effort` are written as they are, while the loop over `resp.Content` needs the prefixed type.